# Questions about trusting Claude's map of a literature

**What does Claude actually draw?**
Given a stack of papers during a conversation, Claude reads them and lays out their argument structure inline. Papers are grouped into clusters by the claim they make, tension lines mark where camps disagree, and every cluster has a panel saying what that camp lacks.

**What does a finished map look like?**
For a grad student with twenty papers on AI in K-12, Claude produced five clusters linked by tension lines: AI literacy, AI-powered pedagogy, Student agency, Assessment & analytics, and Critical & equity. An expanded panel covered one camp's core claim, key voices, points of agreement, and blind spots.

**Are the blind spots established facts about the field?**
No. They are Claude's reading of what a camp consistently undertheorizes. Their value is that they point at gaps that are easy to stop seeing after long immersion in a literature.

**Should I accept the clusters as drawn?**
Treat them as one interpretation of the debate and compare them with your own sense of where the papers sit. A match confirms something. A mismatch means one of two things: you have found a place where you are wrong, or your view is sharper than Claude's. The latter is an insight worth writing up, and is often where your own argument begins.

**Can I keep testing the map as I read more?**
Yes. Ask Claude to turn the map into an artifact, which keeps it live through the review. A new paper can then be added later and the map redrawn without re-uploading the others.